**Reviewing a pull request where Go code says `AllowedHosts` and Java code says `allowedHosts`. Is one a typo?**

Both are correct. The Claude Managed Agents field names change case by SDK language. Java and PHP use camel case with a lowercase first letter, while C# and Go capitalize the first letter as well.

| API field | Java, PHP | C#, Go |
| --- | --- | --- |
| `allowed_domains` | `allowedDomains` | `AllowedDomains` |
| `blocked_domains` | `blockedDomains` | `BlockedDomains` |
| `allowed_hosts` | `allowedHosts` | `AllowedHosts` |
| `user_location` | `userLocation` | `UserLocation` |
| `max_content_tokens` | `maxContentTokens` | `MaxContentTokens` |

C# and Go also write the agent toolset's `configs` list, which holds the `web_search` and `web_fetch` entries, as `Configs`. `allowed_hosts` belongs to a cloud environment's networking, and the other four fields belong to the web tool entries.